**A token or CA that no one recognizes**

Finding a token or certificate authority (CA) on an MCP tunnel that no colleague can explain raises the question of what to do next. In Claude Enterprise, go through every install and check its CA fingerprint. If the CA or token is still unaccounted for after those checks, the case is one of the listed triggers for the compromise response, under which the tunnel is taken down and a new one replaces it.